**First time making an Entra app. What do I pick on the registration screen for the Claude Desktop Microsoft 365 connector?**

For the connector in Claude for Government, use the Microsoft Entra admin center (GCC High and DoD tenants use `https://entra.microsoft.us` or `https://portal.azure.us`) and do the following:

1. Open **App registrations** in the left navigation and select **+ New registration**.
2. Under **Supported account types**, pick **Single tenant only - {your organization}**. On older portal versions the same choice reads **Accounts in this organizational directory only (Single tenant)**.
3. Don't fill in **Redirect URI** yet. Select **Register**.

The redirect URIs come afterward, on the app's **Authentication** page. One of them contains the **Application (client) ID** shown on the app's Overview page.